**Q: Which monitoring and cloud credential presets did Claude Tag gain around Claude Code 2.1.275? We're on a regional Datadog site.**

The Claude Code 2.1.275 changelog lists five presets added to an access bundle's Credentials tab in Claude Tag admin settings: Amazon CloudWatch, CloudWatch Logs, Amazon SNS, Google Cloud Monitoring and Cloud Logging.

For Datadog, it added presets for four sites: US3, AP1, AP2 and US1-FED. One restriction came with the Datadog change, and it matters if you are setting up a connection: new Datadog connections are limited to Datadog's read and query API routes.